Selecting a profile does not cover every `ant` CLI request to a self-hosted Claude Managed Agents server. Most commands pick up the terminal login profile through `--profile cma-server`, but running `ant auth logout` stops them from using the active profile. One command group disregards `--profile` altogether and needs the server's URL in an environment variable:

```bash
export ANTHROPIC_BASE_URL=https://cma.example.com
```

That group is `ant beta:worker`.